A coffee wholesaler asks for item sales in January, then for the second quarter, and gets the same amount both times. He suspects that he entered the dates wrongly.

The dates were not the problem. Trap 4 in the QuickBooks report traps file of Anthropic's Small Business plugin says `qbo_accounting_get_sales_by_product_summary` accepts `startDate` and `endDate` and then discards them. It always returns year-to-date, and the only hint is that the payload carries `"period": "This Year"`.

The file shows the same call with two ranges:

| Requested range | Returned |
|---|---|
| 2026-04-01 → 2026-06-30 | USD 36,587.65, 22 units, `period: "This Year"` |
| 2026-01-01 → 2026-01-31 | USD 36,587.65, 22 units, `period: "This Year"` |

A quarter and a single month came back identical to the cent. Skills are told to read `period` off the payload and label the figures with what actually came back.